Revoking a Claude Code agent's access to an extra Slack channel, meaning one other than its assigned channel, leaves a record in the Claude Compliance API. The record names the agent in `agent_id`, the channel in `slack_channel_id`, and also includes `slack_team_id`. If the withdrawn grant had applied to the whole workspace, the channel field is empty. This activity has the type `ccr_agent_slack_access_scope_deleted` and is listed by `GET /v1/compliance/activities`.